A medical director disagrees with a recommendation from her plan's AI review tool. It held one request for which the missing records have since arrived, and it approved another that she thinks should be denied. She wants to know what she may change and on what terms.

The Prior Authorization Review Skill from Anthropic's anthropics/healthcare repository lists override rules in `references/rubric.md`. Users can override recommendations in the part of the workflow called Subskill 2. PENDING to APPROVE is allowed if sufficient documentation was received, which covers her first case. APPROVE to DENY is allowed but requires justification, which covers her second. PENDING to DENY is allowed with clinical justification, and APPROVE to PENDING is allowed and also requires justification. The skill produces draft recommendations only, and the payer organization is responsible for final decisions.